**Troubleshooting access to the Claude Code Analytics API**

The Claude Code Analytics API serves daily Claude Code metrics at `/v1/organizations/usage_report/claude_code` and is part of the Admin API. When you can't get access, check the key's scope and then the type of account.

**The key is scoped to one workspace.** Keys limited to a single workspace, including workspace keys, don't work with this API. Replace the key with a Console Admin API key, an access token with the `org:admin` scope, or a personal or service account key scoped to the organization.

**The key is organization-scoped but access still fails.** A personal key has the permissions of its user, and a service account key has the permissions of its service account. Review what that user or service account is allowed to do.

**You can't create an Admin API key.** This is expected on an individual Claude Console account. Go to the Organization settings page (`platform.claude.com/settings/organization`) in the Claude Console and set up an organization first.

**Your organization is on the claude.ai Team plan.** Team plan organizations have no access to the Admin API, so they have none to the Claude Code Analytics API either. Find out whether your company has a Claude Console organization, because the Admin API can be used with that one.

**You run on Claude Platform on AWS.** The API is offered on the Claude API. On Claude Platform on AWS, view Claude Code usage on the **Usage** page in the Claude Console instead.